# Change request triage: two asks against the same GitHub issuer

Both tickets below concern Workload Identity Federation (WIF) on Claude Platform, where a federation rule lets JWTs from a registered issuer act as a service account. Our automation calls the Admin API with an `org:admin` OAuth token.

**Ticket 1: let main-branch deploys of `my-org/my-repo` use the development workspace.** Approved for automation. The scope is `workspace:developer`, one of the two that API callers may use (the other is `workspace:inference`). The Python SDK call is:

```python
client.organization.federation.rules.create(
    name="gha-deploy",
    issuer_id="fdis_01ABCDEFabcdef0123456789XY",
    match={
        "subject_prefix": "repo:my-org/my-repo:ref:refs/heads/main",
        "claims": {"repository_owner": "my-org"},
    },
    target={
        "type": "service_account",
        "service_account_id": "svac_01ABCDEFabcdef0123456789XY",
    },
    workspace_id="wrkspc_01JwQvzr7rXLA5AGx3HKfFUJ",
    oauth_scope="workspace:developer",
    token_lifetime_seconds=600,
)
```

The `subject_prefix` selects the repository's main branch, the claim pins the owner to `my-org`, and minted tokens get a lifetime of 600 seconds.

**Ticket 2: add a `workspace:manage_tunnels` rule on that issuer.** Returned to the requester, for two reasons.

First, the automation cannot create it. A rule with any scope besides `workspace:developer` or `workspace:inference` has to be created in the Claude Console, and later edits happen there as well.

Second, attaching it to `fdis_01ABCDEFabcdef0123456789XY` has a side effect. Once an issuer backs a rule with such a scope, OAuth callers lose the ability to update that issuer, and our pipeline maintains this one from code. The same restriction is why Anthropic suggests giving an `org:admin` bootstrap rule an issuer of its own, so that issuers behind workspace-scoped rules remain updatable through the API. We ask the requester to apply that reasoning here and place the tunnel rule on a separate issuer.